**What could make our code execution hours come out higher than a stopwatch estimate?**

Two billing rules do that for Claude API requests that use the code execution tool without `web_search_20260209` or `web_fetch_20260209` (or later versions).

First, execution time has a minimum of 5 minutes, so adding up the seconds that short scripts take will undercount your usage. Second, files trigger billing by themselves. Files included in a request are preloaded onto the container, so execution time is billed even when Claude answers without calling the tool.

Both kinds of time draw on the same pricing: 1,550 free hours per organization each month, then $0.05 USD per hour, per container. With one of those web tools in the request, code execution costs nothing beyond standard token charges.